# Email: reply to a department asking for its own Claude Enterprise key

**Subject: Re: separate encryption key for the design department**

Hi Priya,

Thanks for reading the rollout plan for customer-managed encryption keys (CMEK), where a key in our own key management service (KMS) wraps the data keys that Anthropic uses to encrypt our stored data. My answers follow your questions in order.

A key just for design is not possible. On Claude Enterprise, a key protects the whole organization, and the organization can have only one. You may be thinking of our developers' setup. Claude Platform, Claude Platform on AWS, and Claude Models on Google Cloud (Anthropic managed) apply a key per workspace, and there one key can serve several workspaces. Which data a key protects also depends on the product, so their coverage list should not be assumed to match ours.

Your team's existing chats and files will not come under the new key. They stay under Anthropic's key and are not re-encrypted. Our key protects only data written after it takes effect.

You asked whether the key could be created near the Tokyo office. A location outside the US is allowed, but Claude Enterprise, like Claude Platform, processes all encryption operations in US regions, so it would cost some latency. I plan to choose from the lowest-latency regions that Anthropic names for our KMS.

As for yesterday's failed attempt, I clicked **Add** and Anthropic's check rejected the key because it did not carry our Anthropic organization ID. That ID ties the key to our organization, and it goes in a key policy condition, a label, or a tag, depending on the KMS. The developers meet the same check at **Verify**.

Daniel